**When a thinking summary is delivered by Claude Sonnet 5.6**

Thinking summaries, the condensed accounts of the model's reasoning, reach a Messages API client only once Claude Sonnet 5.6 has finished that reasoning. An application that streams them therefore has no summary to display in the meantime. It should indicate progress by some other means, or switch to thinking titles, a beta feature that can take their place. A separate precaution applies to code built on LiteLLM, or on any client that waits for text: it needs to avoid timing out while Claude thinks.